A browser tool call in the Claude Messages API can be invoked by the model directly or by a server tool on its behalf. The tool use block records which of the two parties it was. In blocks like `BrowserHoldKeyToolUseBlock` and `BrowserJavaScriptExecToolUseBlock`, that information sits in a field of type `ToolUseCaller`, and the field is named `caller`.

```
BrowserHoldKeyToolUseBlock object
  type: "tool_use"
  id: string
  caller: ToolUseCaller
  input: BrowserHoldKeyInput
  name: "hold_key"
  toolset_name: "browser"
```